A tabletop wargaming club ran a battle-report writer on Claude Opus 3. In July 2025 a member posted that the model was "gone," and the hobbyist who maintained the bot wanted to establish what had actually been announced.

On June 30, 2025, Anthropic announced the deprecation of the Claude Opus 3 model and pointed readers to the Model deprecations page for details.

Deprecation and retirement appeared as separate events in the Claude Platform release notes. Claude Sonnet 3 shows the sequence: its deprecation was announced on January 21, 2025, and it was retired on July 21, 2025, after which all requests to it returned an error. The June 30 entry for Claude Opus 3 reported the first kind of event, a deprecation announcement. The maintainer's next step was to read Model deprecations and plan the battle-report writer's move off Claude Opus 3.